Choosing how a Claude batch handles a thinking block that fails the prefix check (its earlier content no longer matches what it recorded) is done item by item. Each Message Batches item has `params`, and the `thinking` object there is where `block_binding` belongs, giving the location `params.thinking`. On models with preserved thinking, under the beta `thinking-binding-controls-2026-08-01`, the value of one item's `params.thinking` can be this JSON:

```json
{
  "type": "adaptive",
  "block_binding": {"prefix_mismatch_behavior": "drop_block"}
}
```